**Re-run**, on the **Claude Code Review** check in GitHub's **Checks** tab, starts Claude Code's Code Review again on a pull request. It applies when the check run's title is **Code review failed** or **Code review timed out** and the summary doesn't say that a new review was queued automatically. The option is limited to pull requests that aren't from a fork. For a fork pull request, the remaining way to retrigger the review is a top-level `@claude review` comment.